**Thomson Reuters CoCounsel Legal**

Thomson Reuters CoCounsel Legal is a purpose-built legal agent that, according to Anthropic, was reimagined from the ground up using the Claude Agent SDK. It appeared in the demo accompanying Anthropic's February 24, 2026 Cowork announcement. That demo followed Silvern Capital, a fictional company where most teams worked in Cowork and the legal team worked in CoCounsel Legal.